**Q: My Zoom Video SDK bot will run on a Linux server with no soundcard. A colleague told me handling the audio virtually in code is preferred over installing PulseAudio. True?**

Your colleague is right. For headless Linux with no soundcard, the Zoom plugin's `video-sdk/linux` skill in Anthropic's knowledge-work-plugins repository gives two options. One is to run `sudo apt install -y pulseaudio`. The other is a virtual audio speaker/mic in code, which the skill recommends. Its session join example sets a virtual speaker on the session context like this:

```cpp
ZoomVideoSDKSessionContext session_context;
ZoomVideoSDKVirtualAudioSpeaker* vSpeaker = new ZoomVideoSDKVirtualAudioSpeaker();
session_context.virtualAudioSpeaker = vSpeaker;
```